Nadia's team uses Claude through Google Cloud (Anthropic managed) and signs in with the gcloud tool. She needs a list of the team's dreams and has only seen examples aimed at `api.anthropic.com`.

For Google Cloud (Anthropic managed), the beta List Dreams request uses a `claude.googleapis.com` URL that embeds both the Google Cloud project and the workspace ID, under the `global` location, and ends in `/invoke/v1/dreams`. Authentication is a bearer token produced by `gcloud auth application-default print-access-token`. The example also sends the version and beta headers:

```bash
curl https://claude.googleapis.com/v1/projects/$ANTHROPIC_GOOGLE_CLOUD_PROJECT/locations/global/workspaces/$ANTHROPIC_GOOGLE_CLOUD_WORKSPACE_ID/invoke/v1/dreams \
    -H 'anthropic-version: 2026-10-21' \
    -H 'anthropic-beta: dreaming-2026-04-21' \
    -H "Authorization: Bearer $(gcloud auth application-default print-access-token)"
```

Nadia sets the two environment variables to her project and workspace.